A marketer who has no budget figure can still get a campaign brief from Anthropic's Marketing plugin. In that case Claude is directed to produce a channel-agnostic plan and to point out the places where budget allocation would make a difference. This fallback exists because budget range (an approximate amount or a tier) is marked optional among the inputs of the campaign-plan skill, which runs through the `/campaign-plan` command.